**Design note: an invite lookup tool for a Claude Enterprise organization**

*Goal.* A small internal tool answers two questions about invites in a Claude Enterprise organization: whether a given address was invited, and which invites carry certain roles. Both use the Claude API's List Invites endpoint, `GET /v1/organizations/invites`.

*Lookup by address.* The tool passes the typed address as `email`, which filters on the address the invite was sent to. It does not lowercase the input first, because the endpoint's matching is already normalized and case-insensitive. The Users list's `email` filter matches the same way.

```bash
curl -G https://api.anthropic.com/v1/organizations/invites \
    --data-urlencode 'email=user@example.com' \
    -H 'anthropic-version: 2026-10-21' \
    -H "Authorization: Bearer $ANTHROPIC_API_KEY"
```

This lookup leaves out `statuses[]` on purpose. With that filter omitted, pending, accepted and expired invites are all returned, which suits the question of whether someone was invited at all.

*Lookup by role.* The role picker offers exactly the five values that Claude Enterprise organizations accept for `roles[]`: `user`, `owner`, `primary_owner`, `membership_admin` and `managed`. It allows multiple selections, and each selection becomes one repetition of the parameter. The endpoint ORs the values, so the request below returns invites whose `role` is `owner` or `primary_owner`.

```bash
curl -G https://api.anthropic.com/v1/organizations/invites \
    --data-urlencode 'roles[]=owner' \
    --data-urlencode 'roles[]=primary_owner' \
    -H 'anthropic-version: 2026-10-21' \
    -H "Authorization: Bearer $ANTHROPIC_API_KEY"
```

*Portability.* Accepted role values depend on the organization type. Reusing the tool for a Console or API organization would require a different picker list, since those organizations accept a different set of values.